Access to the Rate Limits API on Claude Platform comes through the Admin API, so the Admin API's availability rules apply. Organizations on the claude.ai Team plan can't use the Admin API. An individual Claude Console account can't create an Admin API key; it must first set up an organization on the Organization settings page, `platform.claude.com/settings/organization`. When a company already has a Claude Console organization, the Admin API can be used with that organization.